Someone who keeps work in Linear and Notion and wants to search it, read it, or find out what changed can look for a plugin built for that purpose in the Claude marketplace. The plugin whose listing promises those three things for both services is called Exporter.dev. Searching, reading and seeing changes are the capabilities stated on its marketplace page, and they apply to the user's own Linear and Notion.